Multiplying two numbers for Claude in PHP involves describing the inputs and returning the product as text. With the beta tool runner of the Claude API's PHP SDK, which runs tools automatically, the developer spells out the object type, each property's `type` (plus `description` or `enum` if wanted) and the required names in `input_schema`. The product is cast with `(string)`, and an array result would use `json_encode([...])`, because the closure's signature is `fn (array $input): string`.

```php
$multiply = new BetaRunnableTool(
    definition: [
        'name' => 'multiply',
        'description' => 'Multiply two numbers.',
        'input_schema' => [
            'type' => 'object',
            'properties' => [
                'a' => ['type' => 'number', 'description' => 'First factor'],
                'b' => ['type' => 'number', 'description' => 'Second factor'],
            ],
            'required' => ['a', 'b'],
        ],
    ],
    run: fn (array $input): string => (string) ($input['a'] * $input['b']),
);
```